Which baseline should a lever be compared against when a measured Claude API latency search has run several passes? The one that ran in the pass where the lever itself was measured. A pass runs a set of configurations over the same tasks, interleaved, and always contains the baseline, meaning the current setup. The comparison is written as a ratio together with its interval, with quality and cost per task stated next. All of this goes in the options table, in the column headed `Result: seconds, quality, cost`.